**Q: I ran `npm init -y` for my TypeScript MCP client and installed the packages. Is the generated package.json good enough, or do I have to edit it?**

It needs two edits. The TypeScript "Build an MCP client" tutorial for the Model Context Protocol (TypeScript MCP SDK 2.0.0 or higher, Node.js 24 or higher) has you set `"type": "module"` and define a `build` script:

```json
{
  "type": "module",
  "scripts": {
    "build": "tsc && node -e \"require('fs').chmodSync('build/index.js', '755')\""
  }
}
```

The script does two things in order. First `tsc` compiles the TypeScript code. Then a one-line Node.js command changes the mode of `build/index.js` to `755`, which makes the compiled file executable. Keep the backslashes before the inner double quotes, since the command sits inside a JSON string.